**Our finance team wants Claude Enterprise spend per group. I downloaded the spend CSV and it's just a list of people. Am I missing an export option?**

The spend CSV in Claude Enterprise is organized by member, so a list of people is what you should expect. Two places give you a group view directly. The Analytics API, which pulls usage and cost data into your own tooling, breaks both down by group. The Skills view in the analytics dashboard can also be filtered by group. For a group-level picture of anything else, take the per-member CSV and join it to your own mapping of members to groups. If you go the API route, a Primary Owner has to generate the key.